Before proposing that AI agents join her engineering group's shared work, Lin wants examples from a company that builds these systems. Her director has asked one question: how does Anthropic itself do this?

The piece to read is "Lessons from Anthropic on building effective human-agent teams", found in the Claude Academy collection "Building effective human-agent teams". It describes how work with AI is moving from single-player to multiplayer, and it draws its examples from Anthropic's own teams. A human-agent team here means people and AI agents working together as one team. The piece sits in the group "Insights from companies building human-agent teams", alongside a conversation about how Slack approaches the same thing, so Lin can bring both Anthropic's examples and Slack's view to her director.